**What trace settings can I read for each destination from the `anthropic_telemetry_destinations` data source?**

In the Anthropic Terraform provider, every entry in that data source's `items` list has a read-only `traces` block, which holds the destination's settings for the traces it receives. The block has four attributes:

- `content_mode` (String): what the exported spans contain.
- `enabled` (Boolean): whether the destination receives traces.
- `endpoint_url` (String): the full URL that the API posts traces to, or `null` if the destination doesn't have one.
- `max_content_bytes` (Number): the most bytes of content that one exported span can contain, or `null` if only the API's maximum applies.

All four are read-only, so the data source reports them and does not set them.